**Briefing: "The capability curve" at Code w/ Claude 2026 San Francisco**

"The capability curve" was a session at Code w/ Claude 2026 San Francisco, Anthropic's developer conference. Alex Albert of Anthropic was the speaker. The session took place in San Francisco, USA, on May 6, 2026, and was scheduled for half an hour, from 05:35PM to 06:05PM.

**Subject.** Anthropic's description of the session opens with a premise: "Frontier models are getting more capable, fast." The curve in the title refers to that rise in model capability. From this starting point the description names two topics. The first was direction, meaning where the curve is going. The second was consequence, meaning what the curve implies for developers building on Claude.

**Setting.** The conference around the session offered three kinds of content, which Anthropic lists as keynotes, demos and conversations with the teams behind Claude.

**Availability.** Code w/ Claude 2026 San Francisco was recorded, and Anthropic describes the recordings as "ready to replay." Alex Albert's session is among the recorded material, and its page on claude.com offers a "Watch recording" option.

| Detail | Value |
|---|---|
| Session | The capability curve |
| Speaker | Alex Albert, Anthropic |
| Conference | Code w/ Claude 2026 San Francisco |
| City | San Francisco, USA |
| Date | May 6, 2026 |
| Time | 05:35PM – 06:05PM |